**Claude for internal tools and data analysis at GitLab**

Claude served two technical workflows at GitLab, as described in Anthropic's Claude Enterprise case study. For internal tool development, developers used Claude to create small applications and scripts, which introduced new automation into their workflows. For data analysis, teams uploaded reports and then used Claude to ask questions about them and gain insights from the data.